Strict mode grammar construction in the Claude API ignores `defer_loading` on Claude 5.5 and earlier models. `defer_loading` leaves a tool out of the system-prompt prefix until tool search discovers it, but the grammar is built from the full list of tools whether or not some are deferred. As a result, grammar caching is preserved on these models when tools load dynamically.